A portal built on the merchant agent in Anthropic's `commerce-agents` repository may offer its own routes for reading and deleting memory. Those routes go through `agent.memory.store`, where `agent` is a `MerchantAgent` from `merchant_agent_runtime` and `agent.memory` is the `MemoryRuntime` it holds. A deployment that wants to add its own extensions to the agent has two names for the purpose, each of which appends to what is already there: `extra_delegates` and `extra_presentation_tools`.